**The confidentiality wording I've seen on pharma protocols sounds very corporate. Am I right that the clinical-trial-protocol skill adjusts it for something like a university study?**

Yes. Step 2 (Clinical Protocol Foundation) of the clinical-trial-protocol skill in anthropics/healthcare tells Claude to put a confidentiality statement on the title page stating that the protocol document is confidential, and to adapt that statement based on whether the trial is academic, NIH, or industry-sponsored. The wording it supplies is offered as an example: "THIS PROTOCOL AND ALL OF THE INFORMATION RELATING TO IT ARE CONFIDENTIAL AND PROPRIETARY PROPERTY OF [SPONSOR NAME]." On the page, this statement comes after the protocol identifier and before the sponsor information.